**Architecture decision record: citations for a museum collection guide**

*Date:* September 15, 2025. *Status:* accepted.

*Context.* Our guide answers visitor questions from the museum's own catalogue. It is a retrieval-augmented generation (RAG) application: our search tool finds catalogue entries, and Claude writes an answer from them on the Claude API. Curators want each answer to point to the entry behind it. The first prototype got citations through a document workaround.

*What the platform offered.* Anthropic launched search result content blocks in beta on July 3, 2025. With them, tools could return search results with proper source attribution, and the response cited those sources automatically. The announcement said the citation quality matched that of web search, which removed the need for document workarounds in custom knowledge base applications such as ours. At first the feature had to be enabled with the beta header `search-results-2025-06-09`. On August 8, 2025, it came out of beta on the Claude API and Vertex AI, and that header was no longer required there.

A related release followed on September 3, 2025: support for citable documents in client-side tool results, meaning the results of tools that our own code runs.

*Decision.*

- The catalogue search tool returns search result content blocks, and the document workaround is deleted.
- We do not send `search-results-2025-06-09`, because we call the Claude API, where the requirement ended on August 8, 2025.
- A second tool, which loads a complete exhibition essay, will use the September 3 support and return the essay as a citable document.

*Consequences.* The August 8 announcement named two platforms, the Claude API and Vertex AI. A move to any other platform needs its own availability check.